`computer_20251124` is the computer use tool to replace with the toolset on Amazon Bedrock when you migrate to Claude Opus 5.6 from Claude Opus 5.5 or Claude Sonnet 5.5. Other starting models have a broader step. From Claude Opus 5, 4.8, 4.7, 4.6, 4.5, 4.1, or Claude Sonnet 5, move computer use to the toolset and update your agent loop.